**Once Claude knows my company's name, where does the Common Room plugin have it get details like our industry?**

It gets them from Common Room itself. The plugin's my-company-context.md reference, part of Anthropic's knowledge-work-plugins repository, tells Claude to look up the user's company in Common Room as an Organization. That lookup is meant to return three things: the company's firmographics (its descriptive business attributes), its industry, and its description. The file labels this step "CR lookup" and places it second among its five ways of gathering company context, after fetching the `Me` object and before web search.